Only once does a company that serves Claude to its own customers have to lay the groundwork for keeping their safety data in a bucket outside Anthropic's holding. It agrees to the terms, links its bucket and makes the workspaces that it will use. These three actions make up the organization setup for offering Enterprise Frontier Safeguards (EFS) to customers, a beta offering that also requires Anthropic's approval.